**Q: We've named our Claude Cowork champions, the keen early adopters in each department. I figured they'd just get access on launch day like everyone else. Anything else they need?**

Give them access earlier than everyone else. Champions, the adopters who drive peer adoption of Claude Cowork, need early access so they build fluency before launch and can support their teams from the first day.

Equip them with talking points on three things: how Claude Cowork differs from Chat, who to contact for help, and how to report issues. The first matters because in Chat users collaborate with Claude back and forth, while in Claude Cowork they delegate a task and return to finished work.

Also create a dedicated communication channel where champions share wins, tips and common questions, and recognize and reward what they contribute.